**We use customer-owned storage with Claude but have no customer-managed encryption keys. Will anyone here hear about it if a bucket fails?**

Usually, by email. When a bucket fails or recovers, Anthropic usually emails the organization members whose role lets them manage encryption keys, such as `admin`. The role is what counts, and you don't need an encryption key to get these messages.

Webhook delivery is a separate matter. To receive `external_storage.failed` and `external_storage.recovered`, your organization needs organization webhooks (beta) turned on. An organization with HIPAA readiness enabled can't use them. Otherwise, one that can use customer-managed encryption keys has them already, and one with only customer-owned storage requests access from its Anthropic account team.